**The `u`-prefix strip in toml's `encoder.py`**

The `u`-prefix strip at lines 90-91 of `encoder.py` in toml 0.10.2 was handled differently by two TypeScript ports. Translation A ported it 1:1, because rulebook section S0 forbids deletion, and Translation B, the scratch baseline, removed it. The run1-toml difference report in Anthropic's `code-migration-kit-with-claude-code` repository ruled "both defensible", finding the code provably dead under both implementations. Keeping it, the report said, buys only line alignment for diff debugging, and S0's blanket ban on deletion was doing low-value work in this case.